Keeping tasks in order, planning the day, and having Claude accumulate important context about one's work are all handled by a single plugin. It stays current by syncing with three kinds of tools: the calendar, email and chat. That add-on for Claude is named Productivity. Where an admin manages plugins, it may not be available to a given person yet.